**Q: I assumed every MCP tool needs `--allow-tools` in a plugin eval, and that unmocked tools just fall through to the real server. Right?**

Neither holds by default. When you run `claude plugin eval`, Claude Code registers substitute MCP servers under the same names your plugin's servers use. On a substitute, a tool that has a mock file (such as `evals/mocks/<server>/<tool>.md`) answers from that file and is allowed with no `--allow-tools` grant. A tool that has no mock file doesn't fall through anywhere: Claude simply can't use it.

Real servers start only if you pass `--allow-real-servers` or `--mocks off`, and their tools do need a grant. Also, substitutes aren't a sandbox for the plugin. The plugin itself still runs as you.